An equity analyst covering two dozen companies spends earnings season buried in company documents and spreadsheet revisions, with little time left to think about whether a stock is worth owning. She asks which of her tasks could go to an AI system. In Anthropic's guide "The AI investment firm," the research and diligence seat, part of the front office, splits the work this way: Claude takes on reading filings, model updates and first drafts of notes. The thesis, conviction and management access stay with the team. The split follows the guide's general principle that Claude can handle routine work while people focus on decisions and judgment, so the analyst keeps her view of the company and her contact with its management.